`CLAUDE_CODE_DISABLE_BG_EXIT_HANDOFF` turns off the handoff that keeps background shell commands alive in Claude Code:

```bash
CLAUDE_CODE_DISABLE_BG_EXIT_HANDOFF=1
```

The handoff arrived in v2.1.196 as an agent view change, and agent view is the research-preview screen for managing background sessions. With the handoff active, background shell commands survived the session's process being stopped, restarted, or updated, and this included Windows.